A tunnel CA is the certificate authority (CA) that you supply yourself to an MCP tunnel in Claude Enterprise, and it has to be a root. That root must be private and self-signed, and it must be dedicated to the tunnel rather than shared with other uses. Two common kinds of CA miss the type requirement. An intermediate CA uploads without an error, but each request fails when the tunnel has no other CA. A publicly trusted root is refused by Anthropic.